Kenji's warehouse app runs a stock lookup when the agent asks for one. His code waits for the session to go idle before it hands the answer back, and sometimes it waits a very long time.

With Managed Agents on Amazon Bedrock (beta), he should take the id from the `agent.custom_tool_use` event itself. A `session.status_idle` event's `stop_reason.event_ids` field can also list that id, but that event can come much later, or never. He returns the outcome through Send Events (`POST /anthropic/v1/sessions/{session_id}/events`) as a `user.custom_tool_result` event:

```json
{
  "events": [
    {
      "type": "user.custom_tool_result",
      "custom_tool_use_id": "<id of the agent.custom_tool_use event>",
      "is_error": true
    }
  ]
}
```

`custom_tool_use_id` is 1 to 128 characters long. The optional `content` array carries what the tool returned, and the optional `is_error` flag says whether the execution resulted in an error, as it did here.